**A 400 error when hiding removed accounts**

Summer interns have left a biotech lab, their accounts are deleted, and the operations developer wants them out of September's Claude cost report. He adds the option for hiding removed people to a request grouped only by product, and it fails with a 400 error.

In the beta Usage and Cost Analytics API, `exclude_deleted_users` requires `group_by[]=actor`. An actor is the identity behind a request. Without that grouping, the request returns a 400 error, so he should group by both `actor` and `product`.

The parameter is narrow. It drops only rows whose `actor` is a user with `deleted: true`. Rows for other identities stay, and so do rows with `actor: null`, which hold unattributed usage. To list people only, as the legacy Claude Enterprise per-user reports do, he also passes `actor_types[]=user_actor`.